**Pre-launch checklist for client-side fallback in a Claude SDK**

Run these checks before shipping code that relies on client-side fallback. The feature is middleware in the Claude SDKs: when a request is refused, it tries the request again on the fallback models that the developer has listed.

**Platform.** The feature has beta status everywhere it is offered. Confirm that you run on one of these: Claude API; Amazon Bedrock; Amazon Bedrock (bedrock-runtime); Claude Platform on AWS; Claude Models on Google Cloud (Anthropic managed); Claude Models on Google Cloud (Google managed); Microsoft Foundry.

**Models.** Compare your configuration with the twelve supported models: claude-fable-5-2, claude-mythos-5-2, claude-fable-5-1, claude-mythos-5-1, claude-fable-5, claude-mythos-5, claude-opus-5-6, claude-opus-5-5, claude-opus-5, claude-sonnet-5-6, claude-sonnet-5-5 and claude-haiku-5-5.

**Method.** Search the codebase for Messages calls. Only the beta Messages method, for example `client.beta.messages.create`, is handled by the middleware. Any call outside the beta namespace goes through unchanged and gets no retry.

**List contents.** Make sure that no environment starts with zero fallback models, because an empty list disables the middleware.

**State per client.** The state object records which model answered in a conversation. If the application builds more than one client, give each client its own state. When a state is shared with a middleware whose fallback list is longer, the SDK can report that the state's index is out of bounds.